A bare host name is not what Claude's dialog for adding a Custom Connector calls for. The entry must be complete, which means including the https:// protocol and whatever path components are necessary, such as the `/mcp` in `https://example-server.modelcontextprotocol.io/mcp`. The person to get it from is the developer or administrator of the Model Context Protocol (MCP) server. That full address is the remote MCP server URL.